Truncating a date to its month, shifting a date back one day and counting the days between two dates are the three date operations shown in the sample ShopCo skill from Anthropic's `data` plugin. Truncation is written `DATE_TRUNC('MONTH', date_col)`, the shift is `DATEADD(DAY, -1, date_col)`, and the day count is `DATEDIFF(DAY, start_date, end_date)`. They form the "Date functions" list in the Snowflake dialect notes of the example skill generated by `data-context-extractor` for a fictional e-commerce company.